`message_start` and `message_stop` bracket a Claude API response streamed as raw Server-Sent Events (SSE) over HTTP. They differ in payload: the first event carries the message object under a `message` key, including its `id`, while the last event carries nothing but its own `type`.

```
event: message_start
data: {"type":"message_start","message":{"id":"msg_...","type":"message",...}}

event: message_stop
data: {"type":"message_stop"}
```

The `...` marks stand for values and fields abbreviated in the example.